**At what size does Claude Haiku 5.5 shrink an image?**

*I resize photos to 1,568 pixels in my head because that's the Haiku limit I learned. Still true?*

That limit belongs to the standard image tier, used by Claude Haiku 4.5 and earlier Haiku models. Claude Haiku 5.5 is on the high-resolution tier. Images are downscaled above these thresholds:

| Model | Tier | Long edge | Visual tokens |
| --- | --- | --- | --- |
| Claude Haiku 5.5 | High-resolution | 2,576 pixels | 4,784 |
| Claude Haiku 4.5 and earlier Haiku | Standard | 1,568 pixels | 1,568 |

The higher ceiling means large images can cost more. A 2,000 by 1,500 pixel image uses about 2.5 times as many visual tokens on Claude Haiku 5.5 as on Claude Haiku 4.5.